Priya's document-drafting agent saves its work by passing whole chapters to a tool. The tool's reply is tiny, while the arguments are long. She already has the Claude API removing old tool results, but the chapter text the agent sent in each call still fills the conversation.

She is using context editing, the beta feature (`betas=["context-management-2025-06-27"]`) that prunes stale content from an agent loop. Its `clear_tool_uses` edit, written as type `clear_tool_uses_20250919`, removes older tool results and leaves a short placeholder. To remove the arguments too, she sets the edit's `clear_tool_inputs` option, which also drops the tool call's input parameters in addition to the result. The edit remains trigger-based, firing when the conversation crosses her token threshold, and each clear invalidates the prompt cache from the edited point forward, so the threshold should be high.